A marketing coordinator has heard of one particular tutorial on Anthropic's learning site and wants it displayed in her Claude chat so that she can read along, pictures and all.

In the Claude Academy connector, displaying a single item is the job of `show_content`, one of the four read-only tools Claude uses. It shows one item from Claude Academy at a time. Where the app supports it, that item arrives as a card, an interactive panel that can be read in place with its images. Where the app doesn't support cards, she gets the item's text and a link instead. So whether she sees the pictures inside the chat depends on which app she is using when Claude calls `show_content`.